**`disableNonessentialServices` in Claude Desktop on 3P**

`disableNonessentialServices` ("Block nonessential services") is a boolean managed-configuration key for Claude Desktop on 3P (third-party deployments). Its default is `false`, and it has been available since version 1.2581.0. When on, it blocks connector and site icons, hosted previews, MCP Apps widgets, Linux spellcheck, and GitLab and Gerrit status. Widgets that are blocked show an error.